**Two small interface questions: Claude Code can follow my terminal's light or dark setting, right? And is there any way to see which skills are heaviest on tokens?**

Yes to the first. Claude Code 2.1.111 added a theme option named "Auto (match terminal)", which matches your terminal's dark or light mode. You select it from `/theme`.

For the second, that release also gave the `/skills` menu support for sorting by estimated token count. Open the menu and press `t` to toggle that sort. The counts it sorts by are estimates.